**Q: Who is allowed to download the events CSV in claude.ai, and where does it live? I searched the Compliance API for it and came up empty.**

You won't find it there, because the audit log export is a separate feature and isn't part of the Compliance API. It lives in claude.ai under **Organization settings**, on the **Data and privacy** page: https://claude.ai/admin-settings/data-privacy-controls.

Owners and primary owners can use it to download a CSV file of organization events.

Know what you're getting before relying on it. The export has a capped lookback window, produces only a CSV download, and gives no access to chat, file, or project content. For ongoing programmatic use, standardize on the Compliance API, whose Activity Feed is at `GET /v1/compliance/activities`.